Sofia, a product analyst trying out a command-line chatbot, wants to ask about one particular document but cannot remember its exact name. The chatbot is the Model Context Protocol (MCP) project from the Claude Academy course "Claude with Amazon Bedrock", which lets users chat with a set of fake documents kept in memory.

The project has a document "mention" feature for pointing at a document, written with `@doc_name` syntax. Typing `@` in a prompt lists the documents, such as deposition.md, design.md, financials.md, outlook.md, plan.md and spec.md, and each one is labeled "Resource". Sofia can find the name there and mention it in her question:

```
What does @financials.md cover?
```

The `@` prefix is for mentioning documents. Executing a command in the same chatbot uses a different syntax, `/command_name`.